The Founder's Playbook from Anthropic tells founders that they do not need to join a Y Combinator (YC) cohort to succeed. It makes the point right after quoting YC partner Jared Friedman on how much YC startups rely on AI-generated code. The guide follows it with a broader statement: "founders in 2026 treat AI as core technical and organizational infrastructure."